# X.509 extensions that an MCP tunnel looks for

Teams that issue their own certificates for MCP tunnels on Claude Platform (research preview) prepare two certificates: a CA that is registered with the tunnel, and a server certificate that the tunnel proxy presents during inner TLS. Each required extension belongs to one of them.

**`BasicConstraints` (CA).** It must be present, say `CA:TRUE` and be marked critical.

**`KeyUsage` (CA).** Its list of uses must contain `keyCertSign`.

**`SubjectKeyIdentifier` (CA) and `AuthorityKeyIdentifier` (server).** These two work as a pair. The CA carries the first, the server certificate carries the second, and the values must match. The signature has to come straight from a registered CA, with no intermediate between them.

**Subject Alternative Name (server).** It needs a DNS name matching `<route>.<tunnel-domain>`. One wildcard entry, `*.<tunnel-domain>`, is enough for every route.

**`ExtendedKeyUsage` (server).** This is the conditional one. A certificate may omit it, but a certificate that includes it must list `serverAuth`.

Some rules are not extensions. The CA is uploaded as one PEM-encoded certificate no larger than 8 kB, so a file holding several certificates does not meet the requirement. Both certificates must be within their validity periods, and both share the same cryptographic floor: an RSA key of at least 2048 bits or an ECDSA key of P-256 or larger, signed with SHA-256 or something stronger. An RSA 1024-bit key is therefore too weak in either position, whereas RSA 4096-bit is acceptable in both.